Two identifiers can refer to a Slack workspace in Claude Tag: the workspace object's `id` and the identifier Slack assigns, which begins with `T` and is shown on a channel object as `slack.workspace_id`. Listing channels with the Anthropic Terraform provider calls for the second. That value goes into `slack_workspace_id` (String), and nothing else has to be set for the `anthropic_beta_claude_tag_slack_channels` data source, since all its other arguments are optional.

```hcl
data "anthropic_beta_claude_tag_slack_channels" "example" {
  # Slack's identifier, not the workspace object's id
  slack_workspace_id = "T0123ABCD"
}
```